A four-person infrastructure team has a Slack channel full of alerts and a backlog that nobody has reviewed in weeks. Each planning meeting ends with the cleanup postponed again, because no one has the hours.

Anthropic says Claude Tag, its product for working with Claude in Slack as @Claude, can manage work in the channels a team never had bandwidth for. The examples it names match this team's situation: monitoring backlogs, triaging alerts and surfacing what needs a human to review. The stated aim is that work which keeps getting pushed out can finally be completed.

For this team, that would mean bringing @Claude into the alerts channel to do the monitoring and triage, while the engineers look at the items Claude surfaces for human review.